The proposal-builder skill in Anthropic's small-business plugin tells Claude to take the owner's standard terms from past proposals instead of inventing them. Only if none exist does it use conservative defaults, flagged for confirmation: a deposit of 30% to 50% for material-heavy work and less for pure labor; payment at net 15 or net 30, matched to what the owner's invoices already say; validity of 30 days, or shorter when material prices are moving; and written approval of change orders before work proceeds.